Before a Windows app can record a Zoom meeting to local disk, it needs two controllers from the meeting service: one for recording and one for participants, the second being required for permission checks. The partner-built Zoom plugin (anthropics/knowledge-work-plugins) stores them in globals in its Meeting SDK example:

```cpp
IMeetingRecordingController* g_recordController = nullptr;
IMeetingParticipantsController* g_participantsController = nullptr;
```

They are filled from `meetingService->GetMeetingRecordingController()` and `meetingService->GetMeetingParticipantsController()`. A null recording controller stops setup early with the message "Failed to get recording controller". The function that does this work is `initializeRecording(IMeetingService* meetingService)`.